The freeform breakout of Anthropic's Agent SDK workshop (anthropics/agent-sdk-workshop) describes data for six tool categories, named `knowledge`, `schedule`, `support`, `ops`, `code` and `memory`. A participant enables the categories they want and provides the matching data. The first four expect JSON files dropped into the breakout's data directory. The `code` category works from an actual code directory that `DATA_DIR` points at, and `memory` creates its own file at runtime.